**My first `claude -p` run on a new CI machine only saw some of my claude.ai skills. Is there a wait I can lengthen?**

Yes. When `CLAUDE_CODE_SYNC_SKILLS` is set to `1`, Claude Code downloads the skills enabled for your claude.ai account (claude.ai authentication is required). A `-p` run on a machine that has never synced skills also pauses for the skill list, and `CLAUDE_CODE_SYNC_SKILLS_WAIT_TIMEOUT_MS` controls the length of that pause in milliseconds. The default is 5000. If the time runs out, Claude Code goes ahead, and the first query uses only the skills that have arrived so far. Raise the value in the shell before you start the run:

```bash
export CLAUDE_CODE_SYNC_SKILLS=1
export CLAUDE_CODE_SYNC_SKILLS_WAIT_TIMEOUT_MS=15000
```